A reviewer has left comments on a pull request that Marco opened two weeks ago with Claude Code. He wants to return to the conversation in which the work was done, but he has had dozens of sessions since and remembers only the PR number.

Claude Code can look sessions up by pull request. Marco runs this command, replacing `1234` with his own PR number:

```bash
claude --from-pr 1234
```

The `--from-pr` flag opens the session picker filtered to the sessions linked to that pull request, so he chooses from those alone. There is a second route if he has the link rather than the number: he can open the `/resume` picker and paste the PR URL into its search.